**Q: Our MCP URL is `https://mcp.example.com/help%20desk`. It's HTTPS, so it qualifies for workload authorization grants, right?**

No. HTTPS is necessary, but for workload authorization grants (beta) in self-hosted Claude Managed Agents the URL also can't contain a `%` or a query, and yours has `%20`. A URL like `https://mcp.example.com/tickets` fits. Grants let your server get an OAuth access token per agent, and they have other requirements to check: the MCP server has to use the streamable HTTP transport, each of your servers has to run the latest release, and your API client has to point at your own server. If your organization doesn't have self-hosted Claude Managed Agents yet, request access from your Anthropic account team.